A colleague told Mei that one switch lets Claude execute analysis code on her laptop. Mei, a hydrologist, searches her desktop app and can't find it. Her officemate sees the switch, but it is grayed out.

The switch is **Let Claude Science run code on this computer** in the Claude desktop app, found under **Science** in the sidebar or in **Settings > Capabilities**. When it doesn't appear, the first step is updating the app, so Mei does that.

If the switch is still missing afterward, or grayed out as it is for her officemate, there is another route. Open a Claude Science chat and ask for an analysis. A menu at the top of the chat shows either **Cloud computer** or the computer's name, and picking your computer from that menu selects it for running code.